**Q: What does `[REQUIRED]` mean next to a change in a `/claude-api hillclimb` final report?**

It marks a fix for something broken. A hill-climb repeatedly changes a Claude-powered app and re-runs a fixed eval, and its final report lists every change currently applied to the codebase, each with a tag. `[REQUIRED]` goes on repairs, such as dealing with a parameter that errors on the target model.

The tag doesn't mean "this raised the score the most." A change that improved the score but that you could reasonably decline is tagged `[TUNE]` instead. When you review the diff selectively, the `[REQUIRED]` entries tell you which edits address actual breakage.